A reviewer reading older Java code for the Claude Files API may find a beta header attached to file requests and wonder whether it still belongs there. The Files API is out of beta, so the current approach is `client.files()` with no beta header, provided the Claude Java SDK is at version 2.56.0 or later. The header to move away from is `files-api-2025-04-14`.

```java
// SDK 2.56.0 or later, no beta header
client.files().list();
```